**Our custom collector gets Office agents traces but zero metrics. Did we misconfigure it?**

*I expected the `office_agent.*` counters to show up in our metrics backend alongside everything else.*

That's expected behavior. Office agents don't send metrics to custom OpenTelemetry collectors; the `office_agent.*` counter namespace routes to Anthropic only. The signals still reach you in another form. Every internal product counter also records a span event with the same name on whichever span is active at that moment, so your trace data holds the equivalent of the metrics stream. To use a counter's signal, query span events by the counter's name, for example `office_agent.token.usage`. This applies to custom collectors for Claude Enterprise organizations and for direct-provider deployments (Amazon Bedrock, Google Vertex AI, or a gateway).